**`GET /v1/compliance/apps/chats` filtered by project**

`GET /v1/compliance/apps/chats` in the Claude Compliance API lists a project's chats when it is given two filters together. The `project_ids[]` filter names the project, and it requires at least one `user_ids[]` value beside it. Obtain the user IDs by enumerating them through List organization users, then build the query:

```http
GET /v1/compliance/apps/chats?user_ids[]={user_id}&project_ids[]={project_id}
```